**Q: What is the graphing skill in claude-tag-data-viz for?**

It composes polished charts from tabular data. The skill is part of the claude-tag-data-viz plugin in Anthropic's GitHub repository anthropics/claude-tag-plugins. It builds charts with chartkit, a set of plotting primitives in the skill's `scripts/` directory. Its description lists timeseries, bar, line, area, pie and scatter charts, "or anything else the data calls for." Output can be PNG, SVG, or a self-contained interactive HTML file. The skill is meant for cases where a user asks to chart, graph, plot, or visualize data and wants something better than raw matplotlib defaults.